**Q: Am I right that the DuckDB Skills plugin does more than run queries against a DuckDB database? I vaguely remember something about docs and logs.**

You remember correctly. According to its listing in the Claude plugin marketplace, DuckDB Skills, the DuckDB Foundation's plugin for Claude Code, covers five kinds of work:

1. Reading any data file.
2. Attaching DuckDB databases and querying them.
3. Searching the documentation for DuckDB and DuckLake.
4. Searching the logs of past sessions.
5. Installing or updating DuckDB extensions.

Database querying is therefore only the second item of the five. The docs you recall are the DuckDB/DuckLake documentation, and the logs are past session logs, both of which the listing says the plugin can search.